**Q: Claude said "On it" in our Slack thread and then nothing for four minutes. Did it hang? Yesterday it just answered me straight away.**

Silence after an acknowledgment is normal for Claude Tag, and the difference from yesterday comes down to the size of the ask. Questions and one-off requests get a direct reply. A longer task gets a checklist instead, showing steps such as "Read 14 open threads" or "Drafted the status summary." After acknowledging a longer task, Claude may post nothing for a while because the work is happening. Watch the working indicator at the bottom of the thread and the checklist, since those two are where progress shows while Claude Tag is otherwise quiet.